A failed first POST can mean that a Model Context Protocol (MCP) server runs an older transport, but revision 2026-07-28 sets two conditions. The status must be `400 Bad Request`, `404 Not Found` or `405 Method Not Allowed`, and the body must lack a recognized modern JSON-RPC error, which a modern server sends for an unsupported version, unknown method or header-validation failure. A client supporting older servers should then GET the same URL, expecting a Server-Sent Events (SSE) stream. It can assume the deprecated HTTP+SSE transport (2024-11-05), and should stay on it, once the stream delivers its first event, `endpoint`.